Prompt injection, in the context of the computer use tool, means commands embedded in content Claude encounters, such as text on a webpage or inside an image. In some circumstances Claude, running as a supported model such as `claude-opus-5-6`, follows those commands even when they conflict with the developer's instructions. They might override what the developer asked for or cause mistakes. Developers should isolate Claude from sensitive data and sensitive actions to avoid the risk.